The lbo-model skill, part of the model-builder plugin in Anthropic's financial-services GitHub repository, gives fixes for three consistency errors in LBO (Leveraged Buyout) models. If sections don't balance, one item should be made the plug, calculated as the difference. If roll-forwards don't tie, meaning a beginning balance doesn't equal the prior ending balance, the links between periods should be verified. If sign conventions are inconsistent, so that additions become subtractions or vice versa, the template's convention should be followed throughout.